Applying for Enterprise Frontier Safeguards (EFS), Anthropic's beta program, takes information that mostly sits with other teams, so request it early. You supply a government ID and a selfie unless you've already verified your identity in the Verification Portal. Legal supplies the legal name and addresses, the registration country, number and date, and the majority owner with any record of ownership. Finance supplies at least one publicly available figure, with its source: revenue, valuation, funding raised, or number of employees. Universities and public bodies give different details.